"Actually, we're bringing a caravan, not a tent." A camper types this into a campsite-finder chat while the assistant is searching forty sites for tent pitches. The app parks the message in a queue until the search returns, and the camper first gets a list of useless results.

Claude Managed Agents has a setting for this, async tools, chosen when the session is created with `async_tools={"type": "enabled"}`; no later update can switch it on. With it, the agent can answer messages while calls run, so open tool calls are no reason to hold anything back.

The client reads the user's input outside the loop that reads the event stream, for example on its own thread, and sends each message at once with `events.send` (`client.beta.sessions.events.send` in the Python SDK). The setting should stay off on Amazon Bedrock and on unsupported models, and it can add runtime and token cost.